**Q: Zoom in Electron is broken. What do I check first?**

Start by confirming the integration surface, meaning the way your app connects to Zoom. That is step one of the Meeting SDK Electron preflight runbook in the partner-built Zoom plugin from Anthropic's knowledge-work-plugins repository. Verify that the app is a Meeting SDK embed path for Electron and not one that only uses a REST `join_url`. The same step notes that wrapper platforms, which it lists as Web, React Native and Electron, require extra runtime and bridge checks, so an Electron app needs those additional checks too. Credentials and lifecycle order come next in the runbook.